Priya maintains a desktop assistant for a logistics firm. Her prototype pastes workflow instructions from every connected server into the system-level instructions, on the theory that an administrator already chose to connect those servers.

The rule she needs comes from SEP-2640, the Model Context Protocol (MCP) Skills Extension, created 2026-04-23 and now Final. It serves Agent Skills (directories containing a `SKILL.md` of workflow instructions) as MCP resources. Hosts, meaning applications like Priya's, MUST treat that content as untrusted model input and run it through the same prompt-injection defenses as any other server-provided text. Being connected does not make a server's skill content authoritative.

She should therefore move skill text out of its privileged position, since hosts MUST NOT rank skill resources above other context. Whether a skill gets loaded at all is decided by explicit user policy.